**Our memory store has both `/notes/` and `/notes-archive/`. I expect a `path_prefix` of `/notes/` in `anthropic_beta_memory` to pick up both, like a plain string match. Will it?**

No. In the `find_one_by` block of the Anthropic Terraform provider's `anthropic_beta_memory` data source, `path_prefix` matches whole segments and must end with `/`. A prefix of `/notes/` matches `/notes/todo.md` but not `/notes-archive/todo.md`.

The field returns only memories whose path starts with the prefix, and omitting it lists the whole store. One warning applies: the value appears in request URLs, so do not include secrets or personally identifiable information in it.

```hcl
find_one_by = {
  path_prefix = "/notes/"
}
```